Minute comes first and hour second, followed by day of month, month and day of week. That is the standard POSIX cron order, `minute hour day-of-month month day-of-week`, used to time recurring agent sessions in Claude Managed Agents (beta). A developer unsure of the syntax can have the Claude Console generate a string or validate one already written. The resulting value, such as `"0 20 * * *"`, goes in the `expression` field of the scheduled deployment's `schedule`.